**Custom tool calls that a Rust client leaves unexecuted (Managed Agents)**

Two permission cases keep a custom tool, one implemented in your code, from running in a Claude Managed Agents session (beta). In the first, the server replies to the call on its own, so the client's match arm is empty: this is `Some(Permission::Deny)` on an `AgentCustomToolUse` event. In the second, the client finds no permission or one it doesn't know. A catch-all arm then skips the tool and can stop with an error, which doesn't close the session. `anthropic::Error::other` builds that error.

```rust
// `other` is the unmatched value of &call.evaluated_permission
let problem = format!("Not running {}: its permission is {other:?}", call.id);
return Err(anthropic::Error::other(problem)); // the session stays open
```